**Q: All sections drafted and refined in doc-coauthoring. What next?**

One more pass over the complete document. Anthropic's doc-coauthoring skill, a workflow in the anthropics/skills GitHub repository for co-writing specs, proposals and decision docs, tells Claude to announce that all sections are drafted and then review the whole text for overall coherence, flow and completeness. Claude offers any final suggestions from that review. It then asks whether you are ready to move to Reader Testing, the third stage, in which a fresh Claude with no context from your conversation tries out the document, or whether you want to refine anything else first.